Nkechi runs a small bakery and has a Pro plan. She wants to wipe the saved summaries of her Claude use, but she worries about losing her recipe-costing chats and the goal she typed in for a scheduled check-in.

The control she needs is "Delete stored reflections" at the bottom of Claude's Reflect page, which holds the monthly recap on Free, Pro, Max and Ultra plans. It removes the stored recaps and can't be undone, but it leaves these in place:

- her chats
- her goals
- ratings and notes that she sent as feedback
- the record of the time she has Claude open

In some cases, a recap can stay stored for longer. If memory is on, a new recap may be generated the next time she opens the page, so seeing one reappear is expected.